For quality checks, an audiobook publisher wants a log line saying why Claude stopped writing each back-cover blurb in a bulk run. The PHP developer tries a snake_case property directly on the loop variable and gets nothing useful.

With the Message Batches API in the Claude PHP SDK, that value is the stop reason, and it sits on the message inside the result. The full path is `$entry->result->message->stopReason`, with the property name in camelCase. It is read for entries whose result type is `'succeeded'`; the other types are `'errored'`, `'canceled'` and `'expired'`.

```php
foreach ($client->messages->batches->resultsStream($batch->id) as $entry) {
    if ($entry->result->type === 'succeeded') {
        echo $entry->customID, ': ', $entry->result->message->stopReason, "\n";
    }
}
```

Printing `$entry->customID` beside it identifies the book, which the line's position cannot do, since batch results arrive in any order.